Ending up in the wrong Anthropic organization is a risk for anyone whose browser is already signed in to a different one, since Claude Console links follow the browser's sign-in. The way around it is to start in the AWS Console: on the **Claude Platform on AWS** service page, choose **Admin** and press **Sign in**, and only then follow links. This also grants the Claude Console Admin role, which is needed to set up the Enterprise Frontier Safeguards beta.